**Why one Zoom event channel is faster**

Opening a new connection for every event adds latency, and that is how Zoom webhooks work according to the Zoom plugin for Claude: stateless, one-time HTTP POST requests in which each event stands alone. A channel that keeps one connection open in both directions and maintains state avoids HTTP overhead, so events arrive with lower latency. The plugin's `setup-zoom-websockets` skill attributes that persistent, bidirectional, stateful behavior to Zoom WebSockets.